Rural Health Clinics, Federally Qualified Health Centers, Rural Emergency Hospitals and independent Critical Access Hospitals are among the healthcare providers that can qualify for nonprofit rates on Claude. Anthropic groups them as certain mission-based healthcare providers, a category that it makes eligible for pricing under Claude for Nonprofits alongside registered 501(c)(3) organizations and K-12 schools.